Anthropic's guide "How to prepare for AI-driven code modernization projects" lists environment and team prerequisites. The environment needs a dedicated remote host for running the workflow, with the codebase and other relevant sources reachable by Claude; test capacity as required by the certificate (the conditions every change must meet); and anything that strengthens the certificate, such as production telemetry, a prod-parallel setup, or production data for replay. On the team side, other teams that depend on the codebase must agree on how they take part, with reviewer time set aside.